The `with client.beta.sessions.events.stream(session_id) as stream:` line comes before the first message in a Python client for Claude Managed Agents (beta, header `managed-agents-2026-04-01`). It opens the session's event stream as a context manager. The `user.message` that begins the turn is sent inside the block, and the loop over `stream` follows.

```python
from anthropic import Anthropic

client = Anthropic()
session_id = "sesn_..."

with client.beta.sessions.events.stream(session_id) as stream:
    client.beta.sessions.events.send(
        session_id,
        events=[{"type": "user.message", "content": [{"type": "text", "text": "Deploy main to staging."}]}],
    )
    for event in stream:
        print(event.type)
```